A job board uses Claude Sonnet 5 to turn resumes into JSON profiles. The engineer on call fears that one morning the requests will land on a newer model generation with different schema rules, because the configuration uses a shorthand model name and the default backup setting.

Neither setting causes that move. For requests with a structured outputs schema, meaning a JSON schema that constrains the response, Claude Platform doesn't shift traffic from Claude Mythos Preview or a model numbered 5.5 or lower to a later model through a model alias. The server-side fallback value `fallbacks: "default"` doesn't do so either.

The engineer can leave both settings in place. When the team decides to upgrade, someone has to write the later model's name, such as `claude-sonnet-5-6`, in `model` or in a `fallbacks` entry.